**Q: My first Safety Cases request came back 200 with zero cases in it. Did I botch the permissions?**

No. A 200 response means that you can list Safety Cases, and that holds even when the list is empty. Listing is the access test for the beta Safety Cases API on all three platforms that offer it: Claude Platform, Claude Platform on AWS, and Claude Models on Google Cloud (Anthropic managed).

On Claude Platform, the test with a Console Admin API key looks like this in the Python SDK:

```python
import os
import anthropic

client = anthropic.Anthropic(api_key=os.environ["ANTHROPIC_ADMIN_KEY"])

for case in client.beta.compliance.review.cases.list(limit=100):
    print(case.id, case.status.type)
```

On AWS or Google Cloud, use that platform's credentials and base URL instead. Whichever platform you call, send the `anthropic-version` header on every Safety Cases API request.